**Q: My MCP client tears down the subscription whenever it receives `notifications/events/error`, since an error means the stream is finished. Right?**

That's not what it means. In the MCP Events extension (SEP-3415, created 2026-10-05), `notifications/events/error` on an `events/stream` push stream reports a recoverable failure, such as one upstream fetch that failed:

```json
{"jsonrpc":"2.0","method":"notifications/events/error","params":{"error":{"code":-32603,"message":"UpstreamError","data":{"reason":"Gmail API 503"}},"_meta":{"io.modelcontextprotocol/subscriptionId":1}}}
```

The subscription remains active after this message, and the server retries and resumes delivery. The notification that ends a subscription is `notifications/events/terminated`, and only that one. Change your handler so an error notification leaves the stream open and keeps listening for further events.